`CLAUDE_CODE_EVEN_MORE_DANGEROUSLY_SKIP_PERMISSIONS` may show up in a Claude Code startup notice even though you never set it. In that case, find where it is set, such as your shell profile, and remove it. On v2.1.311 or later, the variable lets `rm` and `rmdir` commands on critical paths run with no prompt in `bypassPermissions` mode, so `rm -rf ~` can execute without asking. It should be set only in an isolated environment whose contents you can afford to lose.